Step 1, "Dependencies", of the Claude Cookbook's Deepgram notebook (Python, published April 10, 2024) is a cell that downloads the packages needed to transcribe audio with Deepgram and generate interview questions with Claude. It runs four `%pip install` commands. They cover `requests` (which appears twice), `ffmpeg-python`, `deepgram-sdk` with the `--upgrade` flag, and `anthropic`.

```python
%pip install requests ffmpeg-python
%pip install deepgram-sdk --upgrade
%pip install requests
%pip install anthropic
```